**Q: How does Claude Desktop get at our Outlook-type mail and documents, and does it work with GCC High?**

It uses the Microsoft 365 connector. Anthropic's June 22, 2026, announcement for Claude Desktop on AWS, Google Cloud, and Microsoft Foundry says that the connector gives Claude access to mail and documents through your own Entra app, meaning an app in your organization's Microsoft Entra setup. The connector offers tenant allowlisting. GCC High/DoD endpoints are supported, but that support was described as beta at the time of the announcement.